**`canUseTool` and MCP tools flagged for user interaction**

The `canUseTool` callback in the Agent SDK receives calls to MCP tools marked with `anthropic/requiresUserInteraction`, the `_meta` annotation by which a Model Context Protocol server says a tool needs explicit approval. The callback is able to approve those calls. It has that ability because an application built on the Agent SDK is expected to show such calls to a user, so the decision still comes from a person.